**Making Claude Code in VS Code trust a TLS-inspecting proxy**

Dictation and the **Cloud** tab can fail until the Claude Code VS Code extension trusts your proxy's certificate. The fix needs extension version 2.1.307 or later and the proxy's root CA certificate in PEM format, which your IT team can supply. If VS Code is connected to WSL, an SSH host, or a dev container, place the file on that system and edit the setting there. Write the full path with no `~`, doubling backslashes on Windows, into the `env` block of `~/.claude/settings.json` as the variable `NODE_EXTRA_CA_CERTS`:

```json
{
  "env": {
    "NODE_EXTRA_CA_CERTS": "C:\\certs\\example-ca.pem"
  }
}
```